**Choosing a search setup for Claude Desktop on 3P**

What an organization already runs points to the right web search option for Claude Desktop on third-party (3P). An existing search MCP server or Amazon Bedrock AgentCore calls for a remote search MCP in `managedMcpServers`. An existing custom gateway can carry gateway-side search. Wanting Brave, Tavily, Exa, or an in-house server as the backend, on any provider, leads to built-in search, also placed in `managedMcpServers` and also the fit for Amazon Bedrock or a custom gateway. Relying on the inference provider's own backend, where the provider has one, is provider-native search.